Revenue is shown three ways in an initiating-coverage report: as a growth trajectory (chart_02), by product (chart_03) and by geography (chart_04). Gross margin evolution (chart_10), EBITDA margin progression (chart_11) and the free cash flow trend (chart_12) round out the group, which the skill names Financial Performance. Stock price performance over 12-24 months (chart_01) stands alone under Investment Summary. Both groupings come from Task 4 of the initiating-coverage skill in anthropics/financial-services.